**First event says `claude-opus-4-8`, request said `claude-fable-5`**

A streamed follow-up to the Claude API names `claude-fable-5`, yet `message_start` reports `claude-opus-4-8`, and no `fallback` block appears. The model was chosen before the stream opened, because `claude-opus-4-8` had answered an earlier turn after a refusal. The settings in force for this turn are those of the `claude-opus-4-8` entry in `fallbacks`. Server-side fallback (beta) produces this pattern through sticky routing, which is best effort.